Asymmetric signing is the optional way for a server to prove its identity to a webhook endpoint in SEP-3415, the Model Context Protocol (MCP) Events Extension (created 2026-10-05, status Final). Gateways that allowlist known servers need it, because a symmetric HMAC secret is shared with the endpoint and cannot prove which server sent a delivery. It stays optional so that simple and serverless servers are spared key management. The key has to come from an origin the client already authenticates, never from the delivery itself, or the allowlist becomes trust-on-first-use.